**Q: I figured I'd set up audio and chat handling first and then join, so everything's ready when the meeting opens. Is that how the Zoom plugin lays it out for Electron?**

No, it puts that setup after the join. In the Join Meeting Pattern example for the Electron Meeting SDK, part of the partner-built Zoom plugin in Anthropic's knowledge-work-plugins repository, the app calls the join/start meeting API and then waits for in-meeting callbacks. Initializing controllers comes next, as the fifth and last step. The example names five controllers, one each for audio, video, chat, share and participants, and says to initialize the required ones. Your audio and chat controllers therefore get initialized once the wait for in-meeting callbacks is over.